**Q: New to audit logs here. What's inside the `entity_info` column in the Claude Enterprise export?**

An entity is the thing that an event affected, such as a user account or a project, and `entity_info` describes it when that is relevant. It has four fields:

- `type` (`AuditEntityType`): what kind of entity it is
- `uuid` (`str`): the entity's UUID
- `name` (`str | None`): its name, when available
- `metadata` (`dict[str, Any] | None`): related metadata, when available

Only `name` and `metadata` are nullable. Titles of chats and projects aren't exportable in audit logs, so rely on `uuid` to identify those. What `metadata` holds depends on the type; an `account` entity has `email_address`, for instance.